A DevOps team finds an access token in an older snapshot of the notes kept by its Claude Managed Agents deployment helper. They want the text erased, yet they hesitate, because the record of who wrote that change and when is what their investigation depends on.

Redaction in Managed Agents memory stores (public beta) separates the two. A memory version is the immutable snapshot of a stored file made at each change, and redacting one scrubs its content while preserving the audit trail of actor and timestamps. Exactly four fields are cleared: `content`, `content_sha256`, `content_size_bytes` and `path`. Everything else on the version stays, including `created_by`, and the version gains `redacted_at` and `redacted_by`.

With the Python SDK:

```python
client.beta.memory_stores.memory_versions.redact(version_id, memory_store_id=store.id)
```

Since `path` is among the cleared fields, the redacted version no longer shows the file's name.